Two IDs show up in one response from a pet supply store's ordering agent: `srvtoolu_01ABC123` and `toolu_01XYZ789`. The developer sends back a result for each, and the Claude API rejects the follow-up request.

Only one of them is hers to answer. The `srvtoolu_...` ID belongs to a `server_tool_use` block, which is Claude's call to the tool search tool, the feature that lets Claude 4.5 and later models find tools on demand. That search runs on Anthropic's servers. A `tool_result` must never be returned for it.

The `toolu_...` ID belongs to a `tool_use` block, where Claude calls a tool that the search discovered, such as the store's stock lookup. Her code runs that tool and returns a `tool_result` for it in a user message, exactly as in standard tool use. The assistant's content goes back unchanged, search blocks included.